A developer handed a credential that lists members and workspaces successfully may be surprised when the same credential fails on a request for a Claude response. If the string begins with `sk-ant-admin`, that result is expected. This is an Admin API key, issued by an organization admin through the Claude Console. Its coverage is most of Anthropic's Admin API (OAuth-only endpoints such as federation rules excepted), and the Messages API does not accept it.